**How can I tell whether cloudflared actually connected?**

Read its logs. In the MCP tunnels quickstart for Claude Platform (research preview), cloudflared is one of the two tunnel containers, and it prints `Registered tunnel connection` on success. Filter for that phrase on macOS or Linux:

```bash
docker compose logs cloudflared | grep "Registered tunnel connection"
```

In Windows PowerShell, swap in `Select-String`:

```powershell
docker compose logs cloudflared | Select-String "Registered tunnel connection"
```

A healthy stack shows four matching lines. If you ran the check immediately after `docker compose up -d` and saw nothing, the containers may still be coming up, since they take a few seconds. Run the command again before assuming a failure.